The problem that a linked cloud account solves is one of identity. Anthropic can't tell on its own that an AWS account calling Claude belongs to a particular organization. This holds even when that organization's security team is approved for the Cyber Verification Program, one of the programs that give approved organizations more access. Once the organization proves that it administers the AWS account and the account is linked, the programs it has approval for can apply there.